**Proxies and hosting platforms in Claude's OAuth discovery**

A proxy or hosting platform placed in front of an MCP (Model Context Protocol) server can alter the responses that Claude needs for a connector's OAuth discovery. It may rename the `WWW-Authenticate` header, drop it, or answer `403` on the `/.well-known/` paths before the request gets to the application. To see what Claude sees, inspect the response at the deployed edge using `curl` from a public network. Don't use a tool that runs inside the platform for this check.